**Measuring whether a new skill description triggers more often**

After rewording the description of a Claude Code plugin skill, trying a single prompt shows only whether Claude invoked the skill that one time. To learn how often it triggers over a range of realistic prompts, write an eval case and rerun it whenever the description is edited. The case uses the `tool_used: Skill` grader, and the command that runs it is `claude plugin eval`.